**Placing spot in its 52-week range**

A carry trade evaluation in the LSEG Financial Analytics Plugin checks the pair's 52-week range, where the rate currently sits in it, and which way the trend points. The price history behind these judgments is requested for the pair's RIC (the identifier passed for the pair) with `interval: "P1D"` and `tenor: "1Y"`. The tool that returns it is `tscc_historical_pricing_summaries`, called by Claude in the "Historical Spot Context" step of `/analyze-fx-carry`.